An advisor whose firm has no portfolio platform connected still receives an alternative-investments brief. The liquid assets and the investment policy statement (IPS) target appear as "— pending [source]", the advisor is told the platforms could not be reached, and three options are offered: paste, upload, or skip. This applies when all three portfolio reads, for Orion Connect, Addepar and Envestnet, come back `NOT CONNECTED`. It is the graceful-failure rule in Step 2 of alts-brief, a skill in Anthropic's Claude for Financial Advisors plugin.